**What does the Python event loop look like for a Claude Managed Agents session with a custom tool, and when should it exit?**

Open the stream first, send the `user.message` inside it, and then iterate. This Claude Managed Agents (beta, header `managed-agents-2026-04-01`) loop assumes an existing `session` and your own `get_weather` function:

```python
with client.beta.sessions.events.stream(session.id) as stream:
    client.beta.sessions.events.send(
        session.id,
        events=[{"type": "user.message", "content": [{"type": "text", "text": "What's the weather in Tokyo?"}]}],
    )
    for event in stream:
        match event.type:
            case "agent.message":
                print("".join(block.text for block in event.content if block.type == "text"))
            case "agent.custom_tool_use":
                result = get_weather(**event.input)
                client.beta.sessions.events.send(
                    session.id,
                    events=[{
                        "type": "user.custom_tool_result",
                        "custom_tool_use_id": event.id,
                        "content": [{"type": "text", "text": result}],
                    }],
                )
            case "session.status_idle":
                if event.stop_reason and event.stop_reason.type == "end_turn":
                    break
```

Text comes from the blocks in `event.content` on `agent.message`. An idle event alone doesn't end this loop: it breaks only when `stop_reason` is present and its `type` is `"end_turn"`.